**Hmm, my eval report's average seems to be computed over fewer cases than I ran. A handful have `status: truncated`. Are they being dropped?**

They are counted but kept out of the means, by design. In the `results.jsonl` format that `/claude-api build-eval` uses for Claude apps, `status` takes one of two values. It is `ok` for a normal row and `truncated` when the response ran into `max_tokens`.

The report tallies truncated rows so that you can see how many there were, then excludes them from the averages instead of scoring a clipped answer as incorrect. Your runner has to set the field: write `truncated` whenever a response hit the `max_tokens` limit, and record `stop_reason` on the same row.